**/ankra-harden and /ankra-triage**

The Ankra plugin for Claude includes `/ankra-harden` and `/ankra-triage` among its slash commands. `/ankra-harden` runs a security pass over an Ankra organisation, looking at tokens, access grants, secrets and image findings. `/ankra-triage` investigates a failing workload, deployment or Ankra operation and proposes the fix.

```
/ankra-harden
/ankra-triage
```